A program that reads all of an organization's skill usage from the Claude API has to find the rows in each response and know when the last page has arrived. In a 200 response from `GET /v1/organizations/analytics/skills` (Get Skill Usage, for Claude Enterprise organizations using a `read:analytics` key), the per-skill rows sit in the array named `data`. The end of the results is marked by a null cursor in `next_page`, which otherwise holds an opaque string. A final page therefore ends with:

```json
"next_page": null
```

The JSON object has no top-level fields besides these two.